A landscape architecture firm has a plant reference curated by its senior botanist and separate working notes for each client project. Keeping both in one folder means project scribbles end up among the reference entries.

Claude Managed Agents lets one session attach up to 8 memory stores, which are persistent text collections in public beta. Several stores make sense when parts of memory differ in owner or lifecycle. In Python:

```python
session = client.beta.sessions.create(
    agent=agent.id,
    environment_id=environment.id,
    resources=[
        {"type": "memory_store", "memory_store_id": plants.id, "access": "read_only"},
        {"type": "memory_store", "memory_store_id": project.id, "access": "read_write"},
    ],
)
```

One agent config can serve a separate store per end-user, team or project this way. Cloud sandboxes enforce `"read_only"` at the filesystem level; on self-hosted sandboxes, `bash` can still alter the local copy.